The top-level `cache_control={"type": "ephemeral"}` argument enables automatic prompt caching in the Anthropic Python SDK. Paired with a trailing `"role": "system"` entry (a mid-conversation system message), it adds an instruction while earlier cached turns remain unchanged. The system entry comes directly after a `user` turn. A conversation this short is below the minimum cacheable prompt length, so caching starts only once it grows.

```python
client = anthropic.Anthropic()

response = client.messages.create(
    model="claude-opus-5-6",
    max_tokens=1024,
    cache_control={"type": "ephemeral"},
    system="You are a code review assistant. Be concise.",
    messages=[
        {"role": "user", "content": "Review process() in utils.py for performance issues."},
        {"role": "assistant", "content": "Consider a generator for large inputs."},
        {"role": "user", "content": "Now review the calling code that invokes process()."},
        {
            "role": "system",
            "content": "From now on, every suggestion must include explicit type annotations.",
        },
    ],
)
```